**Q: I'm fetching a Zoom meeting's participant report by UUID, and the UUID has a slash in it. One pass of `encodeURIComponent` should handle that, shouldn't it?**

One pass isn't enough. The usage-reporting guide in the partner-built Zoom plugin (Anthropic's `knowledge-work-plugins` repository) says a UUID containing `/` or `//` must be double-encoded. The report comes from `GET https://api.zoom.us/v2/report/meetings/{meetingId}/participants`, where `meetingId` may be either the meeting ID or the meeting UUID. The guide's example encodes twice only when a slash is present and otherwise leaves the value alone:

```javascript
const encodedId = meetingId.includes('/') 
  ? encodeURIComponent(encodeURIComponent(meetingId))
  : meetingId;
```

It then puts `encodedId` into the URL path in place of `{meetingId}` and reads `participants` from the response.